A support administrator configured a web proxy for the engineers who use Claude Code in a terminal. Those same computers run Claude Desktop, and he assumes that the app is a separate program that his changes can't touch.

His assumption is wrong on devices connected to Claude for Government. Claude Desktop runs Chat, Cowork, and Code through its own Claude Code, and that copy reads the Claude Code managed settings, the administrator-deployed configuration on the device. This includes the proxy values in the `env` block and any `requiredMaximumVersion` key. A change to either one reaches the desktop app as well as the command-line tool, which is in early access in Claude for Government.

On devices that run both, he should also keep `"parentSettingsBehavior": "merge"`. Where the managed settings govern Claude Desktop's sessions, it layers the policy that Claude Desktop supplies under them; without it, Claude Code can ignore that policy.